Money spent on prepaid, discounted usage credits for Claude cannot be refunded, so a $1000 purchase is worth sizing against expected use. Timing matters too, because two factors determine when the credit expires: the subscriber's plan and the place where they live. Both conditions apply to usage bundles, which Pro, Max, Ultra, and Team plans can buy.